# Briefing for Owners: your part in a Claude Enterprise MCP tunnel's certificates

If you hold the Owner or Primary Owner role in claude.ai, an engineer may ask you to add a certificate authority (CA) for an MCP tunnel in Claude Enterprise. Whether that request reaches you depends on the certificate option that the engineers picked for the tunnel stack, the software they deploy for the tunnel.

**When the CA step does not involve you.** With the setup token option, the stack's setup component does the certificate work. It creates the CA, adds it, and both issues and renews the server certificate for the stack's proxy. The CA key is held in the deployment. Of the three options, this one hands the most to the setup component.

**When it does.** The other two options, "your own CA" and "your own server certificate", together make up "your own certificates". In both, your organization creates the CA, and the setup component does not add it. A person with the Owner or Primary Owner role adds it in claude.ai, so an engineer without either role has to bring the CA to someone who has one.

**What your step changes for the deployment.** Because an Owner adds the CA in claude.ai, the stack can run with less. It needs a connect token, but it needs no setup token and no access to `api.anthropic.com`.

**Whether the option is open to your organization.** Your own certificates have the same availability as MCP tunnels. If the engineers ask whether they can use their own certificates, the answer follows from the availability of MCP tunnels.